A fitness app texts members a daily workout tip, and its Python job grabs the first piece of the reply with `content[0].text`. The job ran cleanly on Claude Opus 4.8. Since the move to Claude Fable 5.2, it sometimes fails to find the tip.

The requests contain no `thinking` field, and the two models treat that differently. Claude Opus 4.8 leaves thinking off unless asked. Claude Fable 5.2 runs such a request with adaptive thinking, in which the model determines when and how much to think. Its Messages API response can place `thinking` blocks before `text` blocks, so the first block may not be the answer.

Select content blocks by `type`:

```python
tip = "".join(b.text for b in response.content if b.type == "text")
```

Turning thinking off isn't an option, because `thinking: {type: "disabled"}` returns a 400 error on Claude Fable 5.2.